**Scholar Gateway by Wiley: A Research Connector for Claude**

Scholar Gateway by Wiley is an integration that brings scientific literature into Claude. It provides authenticated access to the most relevant snippets of research papers, which can then be used within Claude. The integration relies on Claude's ability to use remote connectors, which link Claude to services hosted outside it.

*Size of the collection.* More than 3 million peer-reviewed journal articles are available through Scholar Gateway. That total keeps rising, because Wiley adds collections, databases and new articles all the time.

*Subject coverage.* The datasets span key STEM subjects (science, technology, engineering and mathematics) and include articles from a significant number of leading Life Sciences journals. In that field alone, Scholar Gateway holds over 300 journals covering over 900,000 research articles.

*How answers are produced.* Scholar Gateway is in Beta. Rather than depending on general AI knowledge, it searches current literature from Wiley journals and research databases and delivers evidence-backed answers. The Beta reaches Wiley content only. Additional publisher sources have been announced as coming later.

*What a reader can check.* Responses grounded through Scholar Gateway (Beta) come with verifiable citations, complete source metadata and DOI links. A DOI, or digital object identifier, is the persistent identifier of a published article. With these details a researcher can confirm that a claim is backed by sourced research and that AI-assisted work meets professional research standards.